A developer building an agent to analyze a company's earnings may want its claims backed by primary sources and citations. That became easier on May 18, 2026, as it did for due-diligence workflows and financial research agents in general, because richer SEC filing data started coming back in results. The Claude Platform tool that returned this data was the web search tool.